**Q: What does Kepler's CTO mean by "content engineering"?**

John McRaven, CTO of the financial AI startup Kepler, contrasts it with prompt work: "Prompt engineering optimizes a call while content engineering optimizes the system around it." In his view, the model can't be the whole system in finance. Kepler treats it as one stage in a pipeline whose job is to hand the model exactly what it needs at that stage. Anthropic's April 30, 2026 article says the team, whose pipeline used Opus 4.7 and Sonnet 4.6, found that Claude produced better results on precisely defined tasks. Those tasks came with structured domain knowledge, definitions, and hard boundaries on what to resolve versus what to escalate.